An explicit request from the user, or a missing default model: these are the only two conditions under which the QuickDesign skill has Claude depart from Seedance 2.0 reference-to-video (`seedance-2.0-r2v`) in favor of image-to-video. A request counts when the user names the model, as in "use i2v". The default counts as missing when running `quickdesign video models` shows R2V unavailable or inactive in the registry. Outside those cases, `seedance-2.0-i2v` is not to be used.